Someone looking for a new-build home or a piece of land in France can use a Claude plugin to filter offers, compare them with one another, check whether they are available and request a callback. The offers it covers come from M2's partner developers. The plugin is called M2Immo, and it appears in the Claude marketplace.